A platform lead at a logistics company wanted one particular model kept out of developers' hands. She had no interest in maintaining a full list of approved models. Posting "please don't pick this one" in the team chat had not worked.

Claude Code's `deniedModels` setting fits this case. It names models to block, and it works with no allowlist at all. If the organization also deploys `availableModels`, the setting that lists which models users may select, a model in `deniedModels` is blocked even when that list permits it.

```json
{
  "deniedModels": ["claude-opus-5-5"]
}
```

Claude Code then hides the blocked model from the `/model` picker and rejects it as a selection. The picker's Default option skips it as well. The key works only in managed settings, which are the settings an organization deploys, and it requires Claude Code v2.1.283 or later.